**Where do I put my custom rules for the security-guidance plugin? I want some to follow me across projects and some to stay private in one repo.**

Claude Code's security-guidance plugin, which has Claude review its own code changes for vulnerabilities, checks three locations however it was enabled:

| Scope | Path | Use |
| :- | :- | :- |
| User | `~/.claude/claude-security-guidance.md` | Every project on your machine |
| Project | `.claude/claude-security-guidance.md` | Committed with the repository |
| Project local | `.claude/claude-security-guidance.local.md` | Personal overrides |

Rules that should follow you everywhere go in the user file. Private ones go in the project-local file, which you should list in `.gitignore`. This Markdown file supplies extra context to the model-backed reviews. The `security-patterns.yaml` file, which holds regex or substring rules for the per-edit check, is found in the same locations.